Version 0.36.0 (2026-10-20) of `@anthropic-ai/bedrock-sdk`, Anthropic's TypeScript SDK for Amazon Bedrock, made two changes related to user profiles, one for each client class. On `AnthropicBedrockMantle`, Messages requests and token counting requests began carrying `user_profile_id` in the request body. On `AnthropicBedrock`, which doesn't serve user profiles, reading `userProfiles` or `beta.userProfiles` began throwing an `AnthropicError`.